# Annotated entry point for a TypeScript computer use agent

The script below starts an agent on `claude-opus-5-6` with the beta computer toolset from the Anthropic TypeScript SDK. `MyDesktop` is a driver, meaning a class that extends `BetaAbstractComputerToolset20260801` and operates the desktop. `display` and `askUser` are the developer's own code.

```typescript
const client = new Anthropic();
const desktop = new MyDesktop(display, {                          // A
  confirm: (ctx) => askUser(`Allow the "${ctx.member}" tool?`)    // B
});
try {
  const runner = client.beta.messages.toolRunner({
    model: "claude-opus-5-6",
    max_tokens: 1024,
    tools: [desktop],                                             // C
    messages: [{ role: "user", content: "Open the text editor and type a greeting." }]
  });
  for await (const message of runner) {
    console.log(message);
  }
} finally {
  await desktop.close();                                          // D
}
```

**A.** The two arguments match a constructor declared as `constructor(private display: Display, options: BetaComputerToolsetOptions = {}) { super(options); }`. The driver keeps the first, and the parent class receives the second.

**B.** The task needs typing, so the driver implements `protected override async type_(ctx: BetaToolsetCallContext, input: BetaComputerTypeInput): Promise<void>`, which enters `input.text`. Implementing `type`, `key` or `hold_key` makes `confirm` mandatory, except where `configs` disables those tools. As written, the callback shows a person each tool name through `ctx.member` and asks before every call the driver runs.

**C.** The instance itself is the entry in `tools`.

**D.** The `finally` block closes the driver whether the loop completes or fails partway. It reaches this override, where the parent closes first so that no call is still using the desktop when the display connection ends:

```typescript
override async close(): Promise<void> {
  await super.close();
  await this.display.close();
}
```

A prompt on every call does not replace the computer toolset's safety steps, which should be read before the script runs on anything but a throwaway machine.